**Q: Writing the error handler for a Claude Compliance API client. Which HTTP statuses should it expect?**

The common error responses are 400, 401, 403, 404, 409, 429, and the 5xx range, so give your handler a path for each.

Two of them have triggers you can plan around from the start. A 400 `invalid_request_error` comes back from every endpoint when the `anthropic-version` header is empty or names an unavailable version, and from some endpoints when the header is missing. A 429 Too Many Requests relates to rate limiting: all `/v1/compliance/*` endpoints share 600 requests per minute for each parent organization (for each organization, in the case of a standalone Claude Console organization), and the remote session endpoints carry a second request budget on top of that.